**Surely an open-ended assistant on Claude Managed Agents is exactly the case where web search should be left on?**

It's the reverse. The `agent_toolset_20260401` toolset (beta `managed-agents-2026-04-01`) includes `web_fetch` and `web_search`, and each has its own `enabled` flag in the toolset's `configs` array. Set a flag to `true` only when the job, as it has been described, needs the web. A general-purpose or open-ended job doesn't meet that test, so both stay `false`:

```json
"configs": [
  { "name": "web_fetch", "enabled": false },
  { "name": "web_search", "enabled": false }
]
```

If you're building the agent for someone else, tell them how to switch the tools on: change `enabled` to `true` on the relevant entry once their job calls for web access.